Priya builds a support agent with the Claude Agent SDK for TypeScript, and she wrote a nightly script that copies conversation transcripts into her team's storage. The SDK's `SessionStore` option fits this job: a session store is an adapter that writes transcripts to a backend, and it is passed to `query()` as `options: { sessionStore: store }`.

Three reference adapters live under `examples/session-stores/` in the SDK's repository:

- `S3SessionStore` in `s3/src/S3SessionStore.ts`
- `RedisSessionStore` in `redis/src/RedisSessionStore.ts`
- `PostgresSessionStore` in `postgres/src/PostgresSessionStore.ts`

Priya can't install them from npm, because they are unpublished and aren't part of `@anthropic-ai/claude-agent-sdk`. She copies the directory for her backend into her project and installs the matching client (`@aws-sdk/client-s3`, `ioredis` or `pg`). The adapters are reference implementations and aren't maintained as production code.